Being able to reach something inside the `anthropic` package does not mean that it will stay the same across minor releases. An application that depends on a technically public piece of the Anthropic Python SDK can stop working after a minor upgrade if that piece was not intended or documented for outside use. The SDK's SemVer (Semantic Versioning) policy lists this category, changes to library internals, among the incompatible changes allowed in a minor version.